**Q: How do I attach GitHub files to a single Claude chat?**

Start from the "+" button in the lower left corner of the Claude chat interface:

1. Click "+" to open the drop-down.
2. Select "Add from GitHub".
3. In the file browser, pick the specific files and folders that you want Claude to see.
4. Write your message and send it.

Claude accesses and processes the selected content when you send the message, and uses it to inform the response. If you aren't authenticated with GitHub yet, you'll be redirected to GitHub to authenticate before the integration can be used.